Claude Fable 5.1's system prompt page and its system card have names that differ by one word and contents that differ in kind. The system prompt page, https://platform.claude.com/docs/en/release-notes/system-prompts/claude-fable-5-1, holds the prompt that Claude Fable 5.1 uses on claude.ai and the Claude apps. The system card, https://www.anthropic.com/claude-fable-5-1-mythos-5-1-system-card, holds safety evaluations and deployment decisions, and it covers Claude Mythos 5.1 as well as Claude Fable 5.1.